Draft week brings thirty temporary analysts to a sports-data company. Its import job invites the first twenty-six to Claude, then gets a 400 for the remaining four, none of whom has been invited before. The developer searches for an option to choose a different seat level or buy extra capacity in the request.

Neither option exists in the Admin API's invite call. On Claude Enterprise plans that draw members from a finite seat pool, `POST /v1/organizations/invites` automatically takes a seat from the lowest tier that still has availability, and it accepts no tier parameter. When every seat is taken, the request fails with 400 and no seat is purchased.

An administrator has to add seats through the organization's plan management. After that, the job can resend the four failed requests with its Enterprise Admin API key, which needs the `write:members` scope (plus `write:rbac_groups` for `managed` invites or group assignment).